**Q: How do I wipe the road trip planner quickstart and start clean? One of my sessions might still be running.**

Run the teardown script and then the setup script:

```bash
./agents/teardown.sh
./agents/setup.sh
```

`./agents/teardown.sh` archives the Claude Managed Agents resources that the road trip planner uses: its sessions, both agents (the planner and the reviewer), the vault with its credentials, and the environment. It then removes `claude-lock.json`, the file that records the resource IDs. `./agents/setup.sh` provisions a fresh copy. A running session is handled for you, since teardown interrupts it, waits up to 20 seconds for it to go idle, and archives it.